The plugin-dev hook-development skill summarizes nine Claude Code hook events, the moments at which a hook can run. Its summary pairs each event with when it occurs and what it is used for:

| Event | When | Use For |
|---|---|---|
| PreToolUse | Before tool | Validation, modification |
| PostToolUse | After tool | Feedback, logging |
| UserPromptSubmit | User input | Context, validation |
| Stop | Agent stopping | Completeness check |
| SubagentStop | Subagent done | Task validation |
| SessionStart | Session begins | Context loading |
| SessionEnd | Session ends | Cleanup, logging |
| PreCompact | Before compact | Preserve context |
| Notification | User notified | Logging, reactions |